**If a PDF is embedded as base64 in an Anthropic deployment's initial events, does the Terraform data source also show me the file type, or just the encoded data?**

It shows both. The `anthropic_beta_deployment` data source in the Anthropic Terraform provider has a `base64` document source at `initial_events.user_message.content.document.source.base64`, part of the user message sent to each session immediately after creation. That source has two read-only strings. The `data` string holds the base64-encoded document data, and `media_type` holds the MIME type of the document, with "application/pdf" given as the example. The `base64` source is one of four document sources, the others being `file`, `text` and `url`.